`CLAUDE_CODE_EXPERIMENTAL_AGENT_TEAMS` set to `0` turns off Claude Code's experimental agent teams, so subagents that Claude names launch as subagents rather than as teammates (independent instances under a lead session). In `settings.json`:

```json
{
  "env": {
    "CLAUDE_CODE_EXPERIMENTAL_AGENT_TEAMS": "0"
  }
}
```

No new session is needed. Claude Code reapplies settings-file `env` values to the running session on save and rereads the variable each time Claude spawns a subagent, so the next named subagent launches as a subagent. Higher-precedence or managed settings that enable agent teams can still win over a user-level `0`.